**"Animate this" versus "make something like this"**

Two users can upload the same picture and want different results. Saying "animate this" or "split this into frames" points to using the picture itself in the GIF, whereas "make something like this" points to treating it as inspiration, a reference for colors and style. The picture is opened through PIL with `Image.open('file.png')` after `from PIL import Image`. Weighing these two readings is an instruction that Anthropic's slack-gif-creator skill, which covers animated GIFs for Slack, gives to Claude.